# Local or remote: finding a session transcript in the Compliance API

Anthropic's Compliance API returns session transcripts through two families of endpoints, local and remote. Both are content endpoints, a group that also includes chats, files, projects, and project attachments, and all content endpoints serve Claude Enterprise data only. The examples below sort sessions into the right family.

**A Claude Code session on an engineer's laptop.** This is a local session, which means a session on a user's machine. The local session endpoints return transcripts captured while the user is signed in with a Claude Enterprise account. The same family covers Cowork, Claude Science, Claude for Microsoft 365, Claude in Chrome, and the Claude add-ins for Google Docs, Google Sheets, and Google Slides.

**A Cowork session started from a phone.** Cowork appears in both families. A Cowork session started on claude.ai web or mobile is remote, and remote sessions run in the cloud in Anthropic-managed environments.

**A Claude Tag session started in Slack.** The remote session endpoints return it. Claude Tag sessions can also run on a self-hosted runner pool.

**A session in the new projects experience.** It counts as remote no matter where it runs.

**A claude.ai chat.** Neither session family is the place to look. The chat, file, and project endpoints return claude.ai chats, files, and projects.

The classification affects request planning as well. Calls to local session endpoints count only against the 600 requests per minute that all `/v1/compliance/*` endpoints share per parent organization, the tenant's top-level container. Calls to remote session endpoints face a second request budget in addition.